With a launch two weeks away, the lone developer of a grant-writing assistant has no appetite for hand-editing every Claude call so that each nonprofit's traffic is labeled separately.

The labels are Claude Platform user profiles, one per end customer, and Claude Code can add the code. The Claude API skill bundled with Claude Code has a `user-profiles` subcommand. First, the developer needs the organization that serves the nonprofits, plus credentials to create profiles and to send their IDs. Then she runs `claude update`, opens Claude Code in the repository that builds her requests, and enters:

```text
/claude-api user-profiles
```

The subcommand edits code only after she approves its plan, and it asks before sending API requests to test the changes. An engineer should review the new code. That code sends no profile IDs until she turns on the setting that the subcommand names in its final report.